An on-call engineer at a publishing house sees that the nightly report of Message Batches failed with HTTP 400. The log recorded only the status number, so she cannot tell what kind of failure it was.

The response body says more. The Claude API's List Message Batches endpoint (`GET /v1/messages/batches`, beta API reference) can return HTTP status 400 with one of two specific codes:

- `claude_code_key_creator_not_member`
- `organization_on_hold`

Each code is the value of `error.details.error_code` in the response body. Since both share status 400, the status alone cannot separate them, and she changes the report to log that field.

These two are not the only possible failures. Any Claude API method, this one included, can also return the general HTTP errors, so her handler keeps a fallback branch for errors that match neither code.